**Worked example: estimating tokens for one English document on two Claude models**

A developer has an English document of 35,000 characters and wants to know roughly how many tokens it becomes on the Claude API. Tokens are the smallest individual units of a language model. A token can be a word, a subword, a character, or, in the case of Unicode, even a byte. For Claude, how many characters fit in a token depends on both the model and the language.

**Step 1: an earlier model.** On Claude models that came before the newer tokenizer, one token stands for approximately 3.5 English characters. Dividing 35,000 by 3.5 gives about 10,000 tokens.

**Step 2: a model with the newer tokenizer.** Claude 4.7 and later models, along with Claude Mythos Preview, use a newer tokenizer. It produces approximately 30 percent more tokens for the same text than earlier models do. Multiplying 10,000 by 1.3 gives about 13,000 tokens for the unchanged document.

**Step 3: replace the estimate with a count.** Both figures used above, 3.5 characters and 30 percent, are approximations. For an exact number, the developer uses token counting with the specific model the application will call. A count taken on an earlier model does not carry over to Claude 4.7 or later, because the tokenizers differ.

The arithmetic in step 1 is tied to English. For a document in another language, the 3.5-character figure is not the stated ratio, and token counting with the chosen model provides the exact answer.